Anthropic's guide "The AI investment firm" covers how Claude handles investor requests as part of investor relations work. It names three kinds of request: exposure cuts, look-through data and capital-account reports. Claude prepares each of these in the investor's template, using systems of record. The guide groups this task with preparation for allocator meetings in a single use case.